**We use a mix of design, project and engineering tools. Before I pitch this to IT, which Claude connectors can actually be provisioned through our identity provider?**

The feature you want is enterprise-managed authorization, which lets admins provision Claude's MCP connectors centrally through an identity provider, starting with Okta. In its general availability announcement in the Claude changelog, Anthropic listed ten supported services: Datadog, Notion, Slack, Asana, Atlassian, Canva, Figma, Granola, Linear, and Supabase. Datadog, Notion, and Slack were the additions that came when the feature left beta. It is available on Team and Enterprise accounts, and people get connector access automatically on first login.